Raw base64 stopped landing in the Claude Code conversation context for audio, PDF and Office document results on March 5, 2026. Those tool results were instead decoded and written to disk as files carrying the right extension. Binary responses retrieved by WebFetch were also saved, in addition to the summary it produced. Claude Code 2.1.69 listed these changes as an improvement to MCP binary content handling.